A DevOps engineer at an online-course company is preparing a batch transcription job over lecture recordings held in S3 storage. She needs to know whether the job requires her Amazon cloud credentials, and which ones.

The answer depends on how access is granted. According to the environment-variable reference for the scribe skill in the partner-built Zoom plugin (Anthropic's knowledge-work-plugins GitHub repository), `AWS_ACCESS_KEY_ID` and `AWS_SECRET_ACCESS_KEY` are required for batch jobs if pre-signed access is not used. A third variable, `AWS_SESSION_TOKEN`, holds a temporary credential token and is listed as "Often" required.

The AWS credentials come from IAM or are temporary credentials issued by STS, both AWS services. Her setup has no pre-signed access, so she sets the access key ID and the secret access key. Her credentials are temporary ones from STS, so she also puts their token in `AWS_SESSION_TOKEN`.